**Mid-response refusals on the Claude API**

A mid-response refusal is one that arrives after output has begun. The Claude API returns `stop_reason: "refusal"`, and `content` still holds the blocks produced up to that point. Those blocks are incomplete and should be discarded. The rule covers tool calls as well: a refusal can follow a complete `tool_use` block, in which case it takes the place of `stop_reason: "tool_use"`, and that call must not be run.